**Showing estimated cost as results arrive in the Python Agent SDK**

A Python script that reports cost in single message input mode picks result messages out of the stream with an `isinstance` check, falls back to zero when the cost is `None`, and wraps the iteration in try/except. In the Claude Agent SDK the stream comes from `query`, the type to test for is `ResultMessage`, and the client-side estimate is its `total_cost_usd` field.

```python
from claude_agent_sdk import query, ResultMessage
import asyncio


async def main():
    try:
        async for message in query(prompt="Summarize this project"):
            if isinstance(message, ResultMessage):
                print(f"Running total: ${message.total_cost_usd or 0}")
    except Exception as error:
        print(f"Session ended with an error: {error}")


asyncio.run(main())
```